Newfront's insurance management platform lets insurance professionals process complex loss run documents automatically. These documents come in inconsistent PDF formats, and the platform uses AI to extract structured data from them. According to Anthropic's case study on Newfront's use of Claude, the system also eliminates manual data entry by transferring information between modern and legacy platforms.